Each model has its own path on the proxy that a podcast-transcription startup runs in front of Google Cloud. The developer of its show-notes agent planned to write a small relay that rewrites the address per model, because the self-hosted Claude Managed Agents server seemed to take just one address.

No relay is needed. With `inference.provider: gateway`, the required `inference.gateway.url` (`CMA_INFERENCE__GATEWAY__URL`) is the URL that receives model calls, and it can hold a placeholder. When `inference.gateway.format` is `bedrock-invoke` or `vertex-raw-predict`, `{model}` marks where the model ID goes. The `vertex-raw-predict` format adds one rule: the URL must end in `/{model}:rawPredict`.

The startup's proxy accepts `vertex-raw-predict` requests, so this part of the settings file reads:

```yaml
inference:
  provider: gateway
  gateway:
    format: vertex-raw-predict
    url: "https://proxy.podcast.example/models/{model}:rawPredict"
```

The URL has no default, so the developer must always supply it for this provider.